`tunnel.id` and `tunnel.domain` in the Helm `values.yaml` identify which Claude Enterprise MCP tunnel an install belongs to, and Docker Compose installs keep the ID and domain in `.env`. A wrong domain goes unnoticed by the stack's setup component. For that reason, ask an Owner (Owner or Primary Owner) to compare both values with the tunnel's page in claude.ai.